At Henrik's company, every server image comes with the corporate outbound proxy preconfigured, and his habit is to leave that setting alone. He is now preparing machines that will run Claude Code sessions through a separate gateway VM.

For these machines the habit has to change. Self-hosted runners need a direct path to the self-hosted Agent Proxy, which is in public beta. They must not be routed to it through a corporate egress proxy.

Under the runner egress rule, the network rule that limits what runners can reach, `HTTPS_PROXY` stays unset on runners. Henrik therefore removes that variable from the runner image and gives each runner the Agent Proxy's address, `https://<proxy-host>:8443`, with the `--agent-proxy-url` flag or the `SELF_HOSTED_RUNNER_AGENT_PROXY_URL` environment variable.